**Q: Just checking: Canopy's frontend learns the API address from an environment variable when it's built, right?**

That's right. In the API contract of the Canopy build plan, found at prompts/canopy/BUILD_PLAN.md in Anthropic's archived riv2025-long-horizon-coding-agent-demo repository, the base URL is provided through the `VITE_API_URL` environment variable at build time. The React frontend uses that value to reach the API.

The contract sets three more conventions. All endpoints return JSON, errors use standard HTTP status codes, and CORS (cross-origin resource sharing) allows the CloudFront domain as an origin. CloudFront is where the plan has the frontend served, together with S3.